Prefilling means ending the input of a Claude API request with an assistant message. In the Anthropic C# SDK, that is a trailing `AssistantMessageParam` in `Messages`. Prefill is not supported on Fable 5/5.1/5.2, Mythos 5/5.1/5.2, Opus 4.6+, Sonnet 4.6+ and Claude Haiku 5.5. A request to one of these models that includes a prefill returns a 400. Structured outputs are the replacement, and C# code configures them through `OutputConfig.Format`.